Sofia writes firmware, and last winter she typed a long, carefully worded prompt into Claude Code for reviewing interrupt handlers. The conversation itself has long since been cleaned up, and she assumes the prompt went with it.

It is probably still available. Claude Code stores the prompts you've typed in `~/.claude/history.jsonl`, each with a timestamp and project path. This file powers up-arrow recall, `Ctrl+R` history search, and `!` shell-command completion. Sofia can press `Ctrl+R` in a session and search for the wording she remembers.

The retention sweep, which deletes transcripts older than `cleanupPeriodDays`, normally leaves this file alone, and Claude Code keeps it until you delete it. One exception applies: when the HIPAA configuration applies to your sessions, each sweep removes entries older than `cleanupPeriodDays`. Running `claude purge` for a project also deletes the matching prompt lines.